Anthropic's sandboxing code was open sourced to make it easier for other teams to build safer agents, the company said in its October 8, 2025 article on Claude Code. Anthropic stated that it believes other AI companies should consider adopting this technology for their own agents in order to enhance those agents' security posture. It also invited developers building their own agents to look at the code and consider integrating it into their work.